Handing a new Zoom video frame to the screen takes three lines in the Qt example from the partner-built Zoom plugin's SDK wrappers guide: a `QMutexLocker` takes the mutex, the frame is saved, and `update()` triggers a repaint.

```cpp
QMutexLocker lock(&m_mutex);
m_currentFrame = frame;
update();  // Trigger repaint
```

`m_currentFrame` is a `QImage` and `m_mutex` is the `QMutex` guarding it. These lines form `updateFrame(const QImage& frame)`, a method of the `QWidget` subclass with `Q_OBJECT` named `QtVideoWidget`.